Dana hires for three engineering teams and spends her days switching between tabs: one for upcoming interviews, one for stalled applicants, one for half-written feedback. She wonders whether Claude can pull this routine work together from the hiring data her company already keeps in Greenhouse.

The Greenhouse plugin, listed in the Claude marketplace on claude.com, is built for recruiter workflows on a user's Greenhouse data. It offers a daily brief, the week's interviews, candidate status, and debriefs in which notes and stage moves are confirm-first, meaning they wait for approval. It also covers pipeline and source reviews, draft scorecards written from the user's own notes, and an access check. Most of these results are shown as a page. Dana can install it with the "Add to Claude" button on the marketplace listing.